# Questions and answers on the Python MCP client tutorial's settings

**What does "Build an MCP client" produce?**
The 2026-07-28 version of this Model Context Protocol (MCP) tutorial builds an LLM-powered chatbot that acts as an MCP client. It connects to MCP servers and is meant to integrate with all of them.

**Is there anything to study first?**
Completing the "Build an MCP Server" tutorial first is helpful, since it gives an understanding of how clients and servers communicate.

**Which model and limits does the Python version use?**
They are set as constants in `client.py`:

```python
ANTHROPIC_MODEL = "claude-haiku-5-5"
MAX_TOKENS = 10000
MAX_TOOL_TURNS = 10
SUPPORTED_IMAGE_TYPES = {"image/jpeg", "image/png", "image/gif", "image/webp"}
```

**What has to fit inside `MAX_TOKENS`?**
Both the model's thinking and its answer have to fit. Unless instructed otherwise, `claude-haiku-5-5` thinks adaptively, and `max_tokens` is a cap on thinking plus reply. The tutorial sets 10000 and notes that the value should leave room for the two together.

**Where do the four entries in `SUPPORTED_IMAGE_TYPES` come from?**
They are the image types that the Anthropic Messages API accepts: JPEG, PNG, GIF, and WebP, written as `image/jpeg`, `image/png`, `image/gif`, and `image/webp`.

**What does `mode="auto"` do?**
It is an argument to `Client`, the Python MCP SDK object that a program uses to talk to a server. In the following call, `server_params` describes the command that starts the server:

```python
Client(
    server_params,
    mode="auto",
    client_info=Implementation(name="mcp-client-python", version="1.0.0"),
)
```

With `"auto"`, the client probes `server/discover`, and its fallback is the 2025-11-25 handshake. This value is the default in the Python MCP SDK.